A security lead named Tomasz is drafting a slide for management that says, "Claude can no longer run anything outside our restrictions." His team has just pushed an organization-wide policy that confines the shell commands Claude Code runs.

The slide overstates what he has. The policy requires Bash sandboxing, in which the operating system limits where Claude's shell commands can write and which hosts they can reach. Bash sandboxing isn't a security boundary, even when it is required through managed settings. Some tools and commands still run unsandboxed under an organization's policy. Developers can also take more commands out of the sandbox with the `excludedCommands` key.

An accurate slide would say that the managed policy limits writes and network access for sandboxed commands, and it would name those two gaps: tools and commands that run unsandboxed, and developer exclusions.